Seven skills, four slash commands and one agent come with a Claude marketplace plugin that works on CRM (customer relationship management) data through Windsor.ai. The agent is called `crm-analyst`. The commands are `/new-leads`, `/pipeline-report`, `/weekly-crm-summary` and `/duplicate-contacts`. Three of the skills have general names (`crm-get-started`, `crm-insights`, `crm-manage`), and four are named after CRM products (`gohighlevel`, `hubspot`, `pipedrive`, `salesforce`). The plugin that bundles them is Windsor.ai for CRM.